The Photo Restoration plugin, listed in the Claude marketplace, comes with two components. The first is Megascenes Photo Restoration, which the listing says connects to megascenes.com. The second carries the name photo-restoration, written in lowercase with a hyphen. Both appear under the "What’s included" heading of the plugin's listing.